Devon runs a pool supply store and distrusts any order suggestion that arrives as a bare quantity. When he cannot see where a number came from, he opens a spreadsheet and works it out again himself. Anthropic's small-business plugin addresses this habit in its inventory-planner skill, which requires every line of the buy list to carry the numbers behind it.

Five figures appear on each line: velocity (units sold per day), days of cover (how long current stock lasts at that rate), lead time, quantity and cost. The skill gives its reason directly: "An owner who can see the reasoning approves in a minute; one who cannot rebuilds the whole thing by hand." For Devon, a recommendation to reorder chlorine tablets would show the selling rate, the days left, the vendor's lead time, the units to buy and the dollars involved.